facebook-post-content-calendar is a planning skill included in Facebook Posts Skills - Automations.app, a plugin that the Claude marketplace lists with 12 Agent Skills. The listing says that it plans a realistic organic Facebook Page calendar containing four elements: themes, timing hypotheses, owners and dependencies. It applies to organic Page posts only and is not intended for Ads, Reels or publishing.